**Exercise with solution: equip an agent for a desktop invoicing program**

**Problem.** An agent on the Claude API must copy totals from a desktop invoicing program that can only be operated through its windows and buttons. It must write the totals into a report file, and it must remember next week where it stopped. Name the Anthropic-provided tool for each job, say where it executes, and list what the developer has to build.

**Solution.**

*Operating the program.* Use the computer use tool, which is meant for GUIs, web apps and visual interfaces. Claude takes screenshots and sends mouse and keyboard commands. The tool supports two arrangements: self-hosted, where the developer runs the environment, and Anthropic-hosted.

*Writing the report.* Use the text editor tool. Claude can view the file, create it and edit it, always through an implementation on the developer's side. Anthropic supplies a reference implementation for this tool, and one for the bash tool as well.

*Remembering progress.* Use the memory tool, which carries context from one session to another. Claude writes its stopping point under `/memories` and reads it back later. The developer implements the storage backend.

| Where it executes | Tools |
| --- | --- |
| Client (the developer's harness) | Bash, text editor, memory |
| Server (Anthropic infrastructure) | Code execution, web search / fetch |
| Client or server | Computer use |

**What to build.** The developer provides the file operations for the text editor and the storage for memory, since both tools are client-side. A self-hosted computer use environment adds a third item, and the Anthropic-hosted option removes it.